A base-case rate of 10.8% appears in the worked valuation example of Anthropic's initiating-coverage skill (equity-research plugin, anthropics/financial-services). It is rounded from 10.76%, which comes from illustrative inputs:

```
WACC = (90.9% × 11.35%) + (9.1% × 6.5% × (1 - 25%))
WACC = 10.32% + 0.44% = 10.76%
```

The first term is the equity weight times the cost of equity; the second is the debt weight times the pre-tax cost of debt, reduced by the tax rate. Their sum is Task 3's weighted average cost of capital (WACC).